**Before we commit engineering time: which Claude products have stable session transcript coverage in the Compliance API, and which are still beta?**

Three product groups have stable coverage on the session endpoints, which are available to Claude Enterprise organizations. They are Cowork sessions, both local (on users' machines) and remote (in the cloud); Claude Code sessions; and Claude for Microsoft 365 sessions from the Excel, PowerPoint, Word, and Outlook add-ins.

Coverage is in beta for the Claude Science desktop app, the Claude add-ins for Google Docs, Google Sheets, and Google Slides, Claude in Chrome, Claude Tag, and the new projects experience. Note the split among the office add-ins: the Microsoft ones are stable and the Google ones are beta.